**Auto mode availability**

Auto mode, the Claude Code permission mode that replaces routine prompts with a classifier, is available to all users on every provider. That includes the Anthropic API, Claude Platform on AWS, Amazon Bedrock, Google Cloud's Agent Platform, Microsoft Foundry, and signed-in Claude apps gateway sessions. If Claude Code says auto mode is unavailable for your account, check its full requirements. They cover which models are supported and an organization-level control that exists on Team and Enterprise plans.